**Picking one server out of a file with several**

When a catalog or config file holds multiple Model Context Protocol servers, the way to choose one depends on the MCP Inspector client. In the terminal interface, the choice happens on screen: all entries in the file are loaded and you select from the displayed list. That on-screen selection is how the MCP Inspector TUI differs from the CLI, since only the latter of the two offers a `--server <name>` flag.